Every quarter, Ingrid copies Claude Code policy files off a sample of build machines and diffs them by hand to see whether the fleet has drifted apart.

A digest in Claude Code's telemetry replaces that chore. With v2.1.274 or later, she sets this in the `env` block of managed settings (project or local settings don't turn it on):

```json
{"env": {"OTEL_LOG_MANAGED_SETTINGS": "1"}}
```

The `claude_code.managed_settings_resolved` OpenTelemetry event then carries `managed_settings.resolved_sha256`. It is the SHA-256 of the resolved managed settings before redaction, serialized as JSON with recursively sorted keys and no whitespace. Machines sharing a digest resolved the same managed settings, so Ingrid groups by it and investigates the small groups.

The digest requires opting in because someone can recover a short policy by hashing guesses. It is missing on `refused` events and when no managed settings resolved.